**`NODE_EXTRA_CA_CERTS` for a Claude Code self-hosted runner**

`NODE_EXTRA_CA_CERTS`, set in a Claude Code self-hosted runner's environment to a PEM file with a TLS-inspecting proxy's root certificate authority (CA), makes the runner trust that CA. Set it when the runner exits at startup with `RegisterRunner failed:` and a TLS certificate error such as `self signed certificate in certificate chain`. Sessions inherit the variable, so you don't set it again for them. Git doesn't read it, so clones through that proxy need `GIT_SSL_CAINFO` as well. Self-hosted environments are in public beta on Team and Enterprise plans.